**Q: If I add a `/budget-impact` command to my Claude Agent SDK agent, does that give it a new tool for budget analysis?**

No, it gives the agent no new capability. A custom slash command in the Claude Agent SDK is a predefined prompt template that a user triggers with shorthand syntax such as `/budget-impact`. When the user types the shorthand, it expands behind the scenes into the full prompt that you wrote, and the agent works from that text with the abilities it already had.

A keyboard shortcut is a good comparison: the command is syntactic sugar for the person typing. Each command's template is a markdown file in the project's `.claude/commands/` directory, and this holds when you drive the agent from Python with `ClaudeSDKClient`.